Quillit, Civicom's qualitative research product, uses Claude to generate citations that reference interview transcripts and video recordings. Product Manager Jason Deniega described how their accuracy changed: "Before using Claude 3.5 Sonnet, our accuracy rating for citations was around 60-70%. After that, it was between 89-98%. This level of precision is crucial for our clients' confidence in the insights they receive." The quotation appears in Anthropic's case study on Quillit.